**Q: The Claude Files API is upload-only, right?**

It goes both ways. On the input side, you upload a file once and then refer to it by its `file_id` in later requests, so the file doesn't have to be sent again each time. On the output side, you can download files that skills or the code execution tool create.

One workflow can use both halves. Upload a sales dataset, reference its `file_id` across several requests, have Claude produce a summary file with a skill or the code execution tool, and download that file through the Files API.